`PostToolUse` is a Claude Code hook event that, paired with the matcher `Edit|Write`, can run Prettier on the file Claude edited. The hook's shell command uses `jq` to extract `.tool_input.file_path`, stores the result in `f`, and passes it to `npx prettier --write --ignore-unknown`. The configuration goes in the `hooks` object of a settings file:

```json
{
  "hooks": {
    "PostToolUse": [
      {
        "matcher": "Edit|Write",
        "hooks": [{ "type": "command", "command": "f=$(jq -r '.tool_input.file_path') && npx prettier --write --ignore-unknown \"$f\"" }]
      }
    ]
  }
}
```